**Q: I've set an outcome for my Managed Agents session with an event, and now I'm wondering which object keeps track of how it's being evaluated. Any pointers?**

The object is `BetaManagedAgentsOutcomeEvaluationResource`, part of the beta Managed Agents Sessions API on the Claude platform. It holds the evaluation state for an outcome that was defined via a `define_outcome` event.

Its scope is a single outcome, so each such object describes the evaluation of one defined outcome. The two names play different roles: `define_outcome` is the event through which the outcome is defined, and `BetaManagedAgentsOutcomeEvaluationResource` is the resource that carries the state of evaluating it.